**Assigned** and **Limit** are the two values that the Seats page in Claude for Government shows for each seat tier. **Assigned** is how many of the organization's users are on that tier, and the count includes only active users. **Limit** is the number of seats that the organization has been allocated for the tier. A self-managed tier may have no limit at all. For example, a tier showing 40 under **Assigned** and 50 under **Limit** has 40 active users on it out of an allocation of 50 seats.